Outside counsel for a software company plans to save her most damaging document for the final hour of an adverse executive's deposition, as a dramatic finish.

The deposition-prep skill in Anthropic's litigation-legal plugin (repository anthropics/claude-for-legal) advises the opposite: lead with the strongest confrontation. It gives two reasons. The witness is freshest at the start, and the transcript's opening pages are the ones a judge or jury is most likely to see. For adverse witnesses like this executive, the skill says the tightest questions go in the tightest sequences, and everything else is scaffolding.

If she later prepares a rebuttal closing after the deposition, the skill calls for stricter calibration still, because the tribunal remembers the first two minutes and the last two. This guidance follows from treating the outline as oral advocacy, read aloud in real time.